`GetWeather` is an example tool class for the Anthropic Java SDK, which derives a Claude tool's parameters from a class's fields. One of its fields has an enum type, `Unit`, with the constants `CELSIUS` and `FAHRENHEIT`. The class also holds its own logic: `execute()` returns a plain `Weather` object with a public `temperature` field. In this shortened version, the temperature is fixed.

```java
enum Unit { CELSIUS, FAHRENHEIT }

static class GetWeather {
    public String location;
    public Unit unit;

    public Weather execute() {
        return new Weather(unit == Unit.CELSIUS ? "27C" : "80F");
    }
}

static class Weather {
    public String temperature;

    public Weather(String temperature) {
        this.temperature = temperature;
    }
}
```